A data engineer, Marcus, keeps his team's operational records in storage the company owns. He asks whether the data that Anthropic's safeguards systems retain for a new project area can go there too.

It can, through `inference_data_privacy.safeguards_storage` in the Claude API's Create Workspace endpoint (`POST /v1/organizations/workspaces`, beta organization API). With `external`, the data goes, once the attach takes effect, to the External Storage named by `external_storage_id`. With `internal`, it goes to Anthropic's storage or, on a cloud provider's platform, to that provider's storage. The type `none` means the organization's zero data retention applies, and is valid for `safeguards_storage` only.

```json
{
  "name": "Pipelines",
  "inference_data_privacy": {
    "safeguards_storage": {"type": "external", "external_storage_id": "estrg_..."}
  }
}
```

Marcus adds `efs-2026-10-01` to the `anthropic-beta` header and uses a service account's API key.